**Q: Hi! First project with Claude here. I'd like to read up on Claude Sonnet 4.6, Claude Sonnet 4.5 and Claude Haiku 4.5. Are the two 4.5 models bundled into the same document?**

They aren't bundled. Each of the three models has an individual system card, which is Anthropic's detailed documentation for a model:

- Claude Sonnet 4.6: https://www.anthropic.com/claude-sonnet-4-6-system-card
- Claude Sonnet 4.5: https://www.anthropic.com/claude-sonnet-4-5-system-card
- Claude Haiku 4.5: https://www.anthropic.com/claude-haiku-4-5-system-card

Sharing the 4.5 version number doesn't put Haiku and Sonnet in one file, so pick the link that matches both the model name and the version you care about.